Kenji copied his usual load-test command, which includes a warm-up, and added fifty listeners to see how his chat-room MCP server broadcasts updates. He develops the server locally over stdio, and he also worries that one rejected listener will ruin the whole run.

Several rules apply to an MCP Inspector fan-out run, meaning one that uses `--load-subscribe` to time resource-update notifications. More than one subscriber needs an HTTP or SSE server, so Kenji has to target an HTTP or SSE endpoint. The extra sessions use stored credentials only.

He also has to drop the warm-up. Fan-out can't be combined with `--load-connections`, `--load-churn`, stepped load, `--load-warmup` or `--load-open-loop`.

A rejected listener does no harm to the run. A session that fails to open or to subscribe is counted in `failed`, and the run carries on with the remaining sessions.